"Nothing goes out until you say yes" is the sending rule of one email marketing plugin on the Claude marketplace. A marketer first checks the audience, recipient count, sender, subject and final preview. Finished emails can then be pushed directly to Klaviyo, Mailchimp or HubSpot, or sent from the plugin itself, which is Migma.